A spreadsheet analysis assistant carries its latest exchange forward unchanged after a long session is summarized. Those messages mix visible text, tool activity and Claude's reasoning, and the developer is unsure which pieces to copy.

The setting is threshold compaction on the Claude Messages API (beta header `compact-2026-01-12`), paused so that recent turns can be reinserted after the `compaction` block containing the summary. Text and tool blocks stay untouched. The assistant turn loses its `thinking` and `redacted_thinking` blocks, and the turn is dropped if nothing remains. With the Python SDK:

```python
preserved_messages = [
    {
        **message,
        "content": [
            block
            for block in message["content"]
            if block.type not in ("thinking", "redacted_thinking")
        ],
    }
    if message["role"] == "assistant"
    else message
    for message in messages[-3:]
]
preserved_messages = [
    message for message in preserved_messages if message["content"]
]
```

The thinking blocks go because Claude produced them with the full history present, which the summary has now replaced.